A field marketer at an analytics firm needs an invite list for an online event and wonders whether a one-time request justifies building reusable automation. John Albert, a business development rep at Anthropic, handled a similar case with a plain prompt, according to his August 7, 2026 article. One of his account executives asked him to find accounts in the executive's book that would be interested in an upcoming Claude Code for Data Engineering webinar. Albert had no skill for that, and said a prompt was enough for this type of request. Claude checked usage data and CRM history across the book, scored each account against the team's ideal customer profile (ICP), and flagged the best fits along with contacts worth inviting.